**Q: For error handling, can I treat `400` and `404` from the Claude Tag API as one "bad ID" case?**

Keep them apart, since they point to different problems. In the Claude Tag API (beta, Claude Enterprise only), `400` means the `id` isn't a valid identifier of its kind. A valid `id` that can't be resolved gives `404`: a channel or workspace ID that names none of your organization's, or a Bundle ID that doesn't exist or belongs to another organization.

The Bundle `404` comes back for a well-formed request even when the request has other errors, so those errors can stay hidden until you fix the Bundle ID. A missing `anthropic-beta` header also produces `404`, on every request.